**Q: What is Monk in the Claude plugin marketplace?**

Monk is a plugin listed in the Claude marketplace at claude.com/marketplace/plugins/monk, where it is described as an "MCP Server for interacting with Monk Finance Platform." An MCP server here is the connecting piece that gives an AI assistant a set of tools for working with another system, and in this case that system is the Monk Finance Platform. The marketplace page has an "Add to Claude" link, which opens in a new tab, so you can add Monk to Claude starting from the listing itself.